**Semantic search**

Semantic search is the most common way to find relevant chunks in a RAG (retrieval-augmented generation) pipeline, including one built with the Claude API. It relies on text embeddings, which are numerical representations of the meaning in a piece of text, to understand the meaning and context of both the user's question and each text chunk. Keyword-based search works differently: it looks for exact word matches between the question and the chunks.